A freelance developer, Omar, has finished writing the Python functions for checking his Claude prompt, and his test inputs sit in a file called `dataset.json`. What he lacks is the step connecting the file to the code, and he has been tempted to paste the inputs directly into his script.

The evaluation pipeline in the Claude Academy course "Building with the Claude API" is started by loading the dataset from the JSON file and passing it to `run_eval`, the function that runs every test case through Claude and gathers the results in a list:

```python
with open("dataset.json", "r") as f:
    dataset = json.load(f)

results = run_eval(dataset)
```

After these lines finish, `results` holds one entry per test case. Omar should expect a wait: even with Claude Haiku, processing a full dataset can take around 30 seconds.